A nonprofit director may lose a major grant and has started and deleted three messages to Claude, unsure how much to include. He wants three possible years on one screen with a plain explanation of each.

This prompt in a Claude chat covers it:

```
We might lose our $400K federal grant next year. Current budget is about $2.1M: Roughly 60% programs, 25% ops, 15% fundraising. Show me three scenarios side by side: We lose the grant, we stay flat, it grows a bit. I want to flip between dollars and percentages, and if I click a scenario give me the one-line version of what it actually means.
```

It names the thing that might change, gives a total with a rough split, lists the scenarios, and asks for the toggle and the one-line note. Claude responds with three stacked bar charts. He can substitute his own numbers.